A client has pushed a design review to a new time and asked for it to be recorded. The architecture firm's office manager wants the booking tool to change the call that already exists.

The Zoom REST API updates an existing meeting with `PATCH https://api.zoom.us/v2/meetings/{meetingId}`. As shown in the Meeting Automation guide of the Zoom plugin, a partner-built Claude plugin in Anthropic's knowledge-work-plugins repository, the body can change `topic`, `start_time`, `duration` and a `settings` object. Those settings include `host_video`, `participant_video`, `join_before_host`, `waiting_room`, `mute_upon_entry` and `auto_recording`, which takes `'local'`, `'cloud'` or `'none'`.

```javascript
await axios.patch(
  `https://api.zoom.us/v2/meetings/${meetingId}`,
  {
    topic: updates.topic,
    start_time: updates.startTime,
    duration: updates.duration,
    settings: {
      host_video: updates.hostVideo ?? true,
      participant_video: updates.participantVideo ?? false,
      join_before_host: updates.joinBeforeHost ?? false,
      waiting_room: updates.waitingRoom ?? true,
      mute_upon_entry: updates.muteOnEntry ?? true,
      auto_recording: updates.autoRecording ?? 'none'
    }
  },
  { headers: { 'Authorization': `Bearer ${accessToken}` }}
);
```

This code falls back to `'none'`, so the tool must pass `'local'` or `'cloud'` as `updates.autoRecording` to get the recording.